**Putting Claude to work in a Slack channel**

"I want my whole channel to see and steer Claude's work" describes a shared need, where Claude acts as a teammate for a group. The group wants Claude present in its Slack channels, visible to everyone, open to direction from the team, and ready to have work handed to it. The product that adds Claude to Slack this way is Claude Tag.